**Making prefix check outcomes predictable**

On Claude Sonnet 5.5, resending thinking blocks after editing earlier content may or may not produce a 400 error by default. A developer who wants a single outcome on the Claude API has two routes. The first avoids failures: never alter `system`, `tools`, or past turns, and place new information in a final message, which is called an append-only integration. The second turns every failure into a 400 error for code to catch: on each request, send the beta header `thinking-binding-controls-2026-08-01` and set `thinking.block_binding.prefix_mismatch_behavior` to `"error"`.